About 5 more percentage points of solved coding tasks for about twice the cost: that was the gap between two Claude Platform models when each ran at its default effort level, the setting that exchanges cost for intelligence. The cheaper model was Claude Sonnet 5.5 at `high`. The model that solved more, while doing slightly more work on each task, was Claude Opus 5.5 at `medium`. Anthropic measured both on its own SWE-bench Pro subset, counted over 478 problems, whose scores cannot be set against the public leaderboard.